**Q: For a local MCP server bundled in my Claude Code plugin, I assume the config starts with a `type` field like the remote ones do?**

Not in the examples that the plugin-dev mcp-integration reference gives. A stdio (standard input/output) Model Context Protocol server runs as a local child process, and those examples configure it with `command` and `args` and no `type` field:

```json
{
  "my-server": {
    "command": "node",
    "args": ["${CLAUDE_PLUGIN_ROOT}/servers/my-server.js"]
  }
}
```

To pass environment variables, add an optional `env` object:

```json
{
  "my-server": {
    "command": "${CLAUDE_PLUGIN_ROOT}/servers/custom-server",
    "args": ["--config", "${CLAUDE_PLUGIN_ROOT}/config.json"],
    "env": {
      "API_KEY": "${MY_API_KEY}",
      "LOG_LEVEL": "debug",
      "DATABASE_URL": "${DB_URL}"
    }
  }
}
```

A value can refer to a variable, as `API_KEY` does, or be a literal such as `debug`.